**What `/claude-api user-profiles` covers and what it skips**

The Claude Code subcommand below edits your code so that it uses user profiles, the feature that attributes Claude requests to end customers:

```
/claude-api user-profiles
```

In the code it produces, every user profile ID is placed where the cloud platform in question expects to find it. Its work stops at the code. Linking is outside its scope, so any accounts, projects or organizations that your platform requires to be linked remain your job.